To work out what happened to a project whose ID returns a 404 `not_found_error` from the Claude Compliance API, look at its lifecycle events, which outlast the project. They stay visible in the Activity Feed even once the project no longer exists. Compare the ID with recent entries of the types `claude_project_created` or `claude_project_deleted`.